**"Progress updates between tool calls" describes Claude's own notes**

"Progress updates between tool calls" is a heading in the Claude Platform guidance on thinking and on model migration. Under that heading, a progress update is a note that Claude writes itself. Async tools on the Messages API use the same two words for something else: a result that the application sends for a slow call that is still running. A reader looking up which models return pre-call text as `thinking` blocks will meet the first meaning, not the second.